The reachability rule of the Claude Security plugin's Early Reachability Audit is fixed for the whole audit: "a configuration-gated branch is takeable." For each path Claude records the options that must be set to reach it, and a default value is never grounds for pruning the path. One limit applies. The program must accept the recorded options simultaneously, so a path that needs a combination the program rejects is classed as unproven and stays out of the inventory.